`input_tokens` in the Claude API `usage` object is not the size of the prompt. With prompt caching in use, it counts only the uncached remainder. The total is the sum of three fields, shown here with the Python SDK:

```python
total = (response.usage.input_tokens
         + response.usage.cache_creation_input_tokens
         + response.usage.cache_read_input_tokens)
```

An agent that has run for hours may report just 4K in `input_tokens` because the rest of its prompt was served from cache.